**Telling "Billing Disputes" from "Billing Inquiries"**

An insurance customer who writes about "unexpected charges" sits near two closely related categories, "Billing Disputes" and "Billing Inquiries". Concrete past tickets from both, each with its label, give Claude Haiku 5.5 evidence of how similar wording should be categorized and make the boundary clearer. The Claude Cookbook's "Classification with Claude" guide gets such tickets by searching its training data for the closest matches to each new ticket and adding them to the prompt. The technique is few-shot learning with retrieved examples, a form of retrieval-augmented generation (RAG).